**Q: I've built plenty of CI pipelines but not many Claude Code slash-command workflows. How does Anthropic's plugin-dev plugin suggest dealing with things going wrong?**

Its command-development skill, in the `anthropics/claude-plugins-official` repository, lists five error handling best practices in `advanced-workflows.md`:

1. **Fail fast:** detect errors early.
2. **Clear messages:** explain what went wrong.
3. **Recovery options:** provide clear next steps.
4. **State preservation:** keep state for recovery.
5. **Rollback capability:** support undoing changes.

Two patterns in that reference show recovery in practice. "Rollback on Failure" runs a rollback script when the deploy script fails, and "Checkpoint Recovery" logs each step to `.claude/deployment-checkpoints.log` so that the user can resume with `/deployment-resume [last-successful-checkpoint]`.